The `/tabular-review` skill in Anthropic's corporate-legal plugin ends with a next-steps decision tree, following `## Outputs` in the plugin's CLAUDE.md. Claude is told to customize the options to what the skill just produced. The five default branches are draft the X, escalate, get more facts, watch and wait, and something else, and the skill describes them as "a starting point, not a lock-in." The tree is the output, and the lawyer picks from it.